Once a chat has been deleted by its user or removed by retention settings, no Claude Enterprise export contains it, which is why the retention period should be checked before migration dates are fixed. A second thing to settle early is the Primary Owner's history: the personal "Export data" button isn't shown to Primary Owners, and the pilot is the place to test how their work transfers. Both checks belong to planning a move to Claude Desktop on 3P, meaning Claude Desktop on a third-party provider.